**Slide Layout in the Pitch Agent's Formatting Standards**

Anthropic's GitHub repository anthropics/financial-services holds reference agents, skills and data connectors for financial-services workflows. One of its agents is the Pitch Agent, whose pitch-deck skill includes a reference file at `plugins/agent-plugins/pitch-agent/skills/pitch-deck/reference/formatting-standards.md`. The file contains general PowerPoint formatting guidance for creating pitch decks, and it describes that guidance as best practices that should be adapted to the specific template being used.

Layouts vary with the content and the template design, but the reference names five elements that slides commonly contain: header sections with titles and subtitles, content boxes with label sidebars, tables for structured data, charts for visual data representation, and footnote bars at the bottom of the slide. The specific layout of a slide should follow the template provided.

Four content types have a typical structure. A market definition slide uses label boxes with bullet content, plus commentary sections. A TAM (total addressable market) or sizing slide uses metrics callouts, data tables and key takeaways. Competitive analysis takes the form of comparison tables or matrices. A financial summary presents charts with supporting data tables.

Parallel boxes on a slide are governed by alignment principles that depend on how the boxes are arranged. Boxes stacked vertically should be consistent in four respects: left margin position, bullet indentation, text start position and box width. Boxes that sit next to each other horizontally should be consistent in three: top position, internal padding, and height, with the qualification that heights match where the content allows.